After a `terraform destroy` of a Claude Tag configuration, you might notice that the Slack workspace still has its old settings while a Bundle is no longer attached to it. Both outcomes are expected in this beta API, which is for Claude Enterprise organizations only. Settings survive because destroying the workspace resource, `anthropic_beta_claude_tag_slack_workspace`, merely ends Terraform's management of it. The Bundle came off because the resource that attached it, the Bundle target `anthropic_beta_claude_tag_bundle_target`, detaches the Bundle when destroyed.